Draft financial statements and management review arrive on the fourth business day after month-end, together with the tax provision, the equity roll-forward and detailed flux analysis, which is an analysis of variances. Tax, the controller and FP&A own that day. One day earlier, the accounting team and consolidation work through balance sheet reconciliations, intercompany reconciliation and eliminations, and produce the preliminary trial balance and preliminary flux. This is how the close-management skill in Anthropic's finance plugin lays out T+3 and T+4 of its typical 5-day close calendar.